`custom_id` links each result from the Claude Message Batches API to the request that produced it. A Python program assigns the value when building requests, often with an index such as `custom_id=f"classify-{i}"`. Each result exposes the ID as `result.custom_id`, which serves as the key of a dict of successful outputs in the Anthropic Python SDK.

```python
results = {}
for result in client.messages.batches.results(batch.id):
    if result.result.type == "succeeded":
        msg = result.result.message
        results[result.custom_id] = next((b.text for b in msg.content if b.type == "text"), "")
```